**Q: Does CAC in Anthropic's performance-report skill include sales costs as well as marketing spend? I believe it does.**

It does. The marketing plugin's skill, in the knowledge-work-plugins repository, defines customer acquisition cost (CAC) as total marketing plus sales cost / new customers. A related metric, CAC payback period, is the number of months needed to recover CAC from revenue, and the skill treats it as a sign of unit economics health. Two pipeline metrics sit in the same overall marketing group. Pipeline generated is the dollar value of opportunities created, and pipeline velocity is how fast deals move through the pipeline.